Customers of an invoice-matching tool submit jobs, and one has sat waiting for a long while with no error. The developer's alerts only fire on failures, so nothing went off.

With self-hosted sandboxes in Claude Managed Agents (beta), your own worker processes claim sessions from the environment's work queue. A session that stays queued means no worker is claiming work, and a queued session waits rather than failing.

Diagnose it with `GET /v1/environments/{environment_id}/work/stats`, called from outside the worker host with your organization API key. Two fields matter: `workers_polling` is the number of workers that polled in the last 30 seconds, and `depth` is the number of items waiting to be claimed. Use the first for liveness alerts and the second to alert on backlog or scale the worker fleet.